**Example Timeline: From Pilot to Enterprise-Wide Modernization**

Anthropic's Code Modernization Playbook says the journey from initial pilot to enterprise-wide transformation typically follows a predictable pattern. A phased approach builds confidence and expertise while minimizing risk. The playbook's example has four phases.

**Weeks 1-2.** Teams identify a low-risk, high-visibility legacy system, such as a batch reporting module, standalone calculation engine or peripheral integration service. It should be complex enough to showcase AI capabilities but isolated enough that issues won't impact core operations. Teams also conduct "code archaeology": they analyze program flows, map data dependencies and document business rules embedded in legacy subroutines.

**Weeks 3-4.** Claude Code, an agentic coding tool, is deployed to analyze legacy code, extract business logic, document hidden dependencies, generate initial translations to Java or Python, create data flow diagrams and identify technical debt patterns. A proof of concept modernizes a critical subroutine or calculation routine and shows side-by-side execution with identical outputs.

**Weeks 5-8.** The first full system migrates from on-premise servers to cloud. AI agents translate code while preserving exact business logic, generate test suites covering edge cases found in production data, create API wrappers for gradual transition and document every transformation decision. Production cutover, with the legacy system decommissioned, is to be achieved by week 8.

**Month 3+.** Teams take on increasingly complex systems, including core actuarial engines, real-time risk modeling platforms and integrated policy calculation systems. AI agents reuse proven conversion patterns, identify common anti-patterns before they cause issues and suggest architectural improvements beyond translation. Teams establish a "modernization factory" of parallel teams on different systems, shared libraries of conversion utilities, automated testing frameworks and continuous knowledge capture.